`secret_store.project` is the ID of the Google Cloud project that holds the secrets when a self-hosted Claude Managed Agents server uses `gcp_secret_manager`. It applies to that store alone and is required there. Two other settings follow the same rule. `secret_store.region` gives the AWS Region that holds the secrets for `aws_secrets_manager`, and `secret_store.vault_url` gives the key vault's URL, such as `https://my-vault.vault.azure.net`, for `azure_key_vault`.

```yaml
secret_store:
  type: gcp_secret_manager
  prefix: cma_
  project: my-project-id
```